**Three user-or-managed sandbox keys in Claude Code**

`sandbox.allowAppleEvents` lets sandboxed commands send Apple Events on macOS. `sandbox.allowNestedUserNamespaces` lets them create user namespaces on Linux and WSL2. `sandbox.allowNewRepositories` lets them clone or create Git repositories in the working directory on macOS. All three loosen the Claude Code sandbox, which isolates Bash commands from the filesystem and network. They can be set only in user settings (`~/.claude/settings.json`) or managed settings, not in project or local files.